**Q: We asked Claude Tag to respond only when mentioned in our Slack group DM, and it can't make the change. What blocks it?**

Two situations keep Claude Tag from switching a group DM (a Slack direct message among several people) to mention-only replies:

- **Channel-only access.** A guest is in the group DM, and Claude runs there with channel-only access.
- **Blocked member edits.** An admin set **Channel member edits** to **Block** for the workspace or the organization. Despite the word "Channel" in its name, the setting affects this group DM change.

A separate requirement applies to the confirmation card that Claude posts when it can make the change. The person who selects **Confirm** needs a connected Claude account in your organization and can't be a Slack guest.